**Q: Honest beginner question: what's the danger in letting a coding agent see my keys and use my full access, and what should it get instead?**

Anthropic's enterprise guide to securing coding agents, dated November 23, 2026, states the danger in two parts. Anything an agent can read, it can leak, including credentials like a long-lived AWS access key or GitHub token. Anything the agent can do, a compromised or overeager agent can misuse. The guide's recommendation is that an agent's credentials should be short-lived and scoped to the task or job, not to the developer's full access. Leaked credentials and privilege abuse is the first of the four agentic risks the guide identifies.